**Where do the recommendations in the AI-native SDLC playbook come from? I'd like to know whose advice it is before I show it to my leadership.**

They come from Anthropic's Applied AI team. "The AI-native SDLC playbook", a course on Claude Academy, walks through several of that team's best practices for integrating Claude across each stage of the software development lifecycle (SDLC). The practices were inspired by working with Anthropic's customers, and their aim is to accelerate development and make processes run faster. When you present it, describe it as a selection of the team's best practices, since the course covers several of them.